People who keep using claude.ai aren't limited to 28 days counted from their original login. Any action on the site counts as activity, a page reload included, and activity moves the end of the logged-in period to 28 days after the moment of renewal. This renewal takes place hourly with no separate step from the user, and it is the automatic refresh of the Claude web session.